# Nested sub-agents in Claude Code

Sub-agents in Claude Code, the agents that are spawned to handle part of a session's work, gained the ability to spawn sub-agents of their own in version 2.1.172, released June 10, 2026. The nesting was not unlimited: the release capped it at 5 levels deep. The installed version can be checked with `claude --version`.